**Q: A company on our platform uses Claude for its own staff and also offers Claude to its clients. If we onboard it for EFS, are the clients covered automatically?**

They aren't. When your customer serves Claude to their own customers, the Claude Platform onboarding steps can give Enterprise Frontier Safeguards (EFS) only to that customer's internal use, such as the staff traffic in your example. If the company is eligible and wants EFS, have it tell you which of its requests are internal. EFS for its clients isn't something the onboarding steps provide; to ask about that, contact your Anthropic account team.